Oluwaseun limits the folders that Claude can work in on his company's developer laptops. Engineers complained that asking Claude to draft a plan before editing did not work, and one proposed widening the folder list by hand.

Updating made that unnecessary. Claude Desktop v6.28899.2 (2026-11-19) changed `allowedWorkspaceFolders`, the setting that holds the list of permitted folders, in local Code sessions so that Plan mode works. Claude can now read plans in Claude Code's `plans` folder, and write them there in Plan mode, even though that folder is outside the listed folders. Oluwaseun can leave his list as it is, while noting the exception: the `plans` folder is readable, and in Plan mode writable, without appearing in `allowedWorkspaceFolders`. The change was made for local sessions.